**My Claude Code mod's pane showed up on the right on my big monitor, but on my laptop it's a box over the prompt. Did I break something?**

Nothing is broken. A pane drawn by a Claude Code mod has two placements, and the terminal determines which one you see. When the terminal is both wide and in fullscreen rendering, the pane is a sidebar next to the transcript. In every other case, a narrower terminal included, it is a framed region above the prompt.

So the call below can produce the sidebar on one machine and the framed region on another:

```javascript
await $.ui.open({ id: 'hello-tabs', title: 'Hello tabs', focus: true, closeOnEscape: true })
```